**One course reader, many cited questions (Anthropic Python SDK)**

Students in a class ask different questions about the same PDF course reader, and every answer from Claude should cite it. Embedding the PDF as base64 data would repeat the file in each request. Uploading it once yields an ID that each Messages API call can reference. The upload goes through the Files API, and the requests pass the returned `id` as `file_id`.

```python
cited_response = client.messages.create(
    model="claude-opus-5-6",
    max_tokens=1024,
    messages=[
        {
            "role": "user",
            "content": [
                {
                    "type": "document",
                    "source": {"type": "file", "file_id": file_id},
                    "title": "Course Reader",
                    "citations": {"enabled": True},
                },
                {"type": "text", "text": "Summarize this document."},
            ],
        }
    ],
)
```